**`<thinking>` tags in the calculator recipe's output**

`<thinking>` tags wrapped Claude's reasoning in the recorded output of the Claude Cookbook calculator tool recipe (April 3, 2024; Python SDK; code set to `claude-opus-4-1`). They appeared inside the `text` content block that preceded the `tool_use` block, which is the actual tool request. For "What is 15910385 divided by 193053?", the tagged passage named the calculator as the appropriate tool, since it can perform basic arithmetic such as division, noted that it requires a single parameter, `expression`, and concluded that the user had supplied everything needed.